**If cosign says the signature is valid, why does it matter where I got the MCP tunnel digests?**

A valid signature doesn't tell you that the release is the current one. Older signed releases of the Claude Enterprise MCP tunnel stack pass the same check, so a digest read from the registry could verify cleanly and still be an old release.

Get the chart version and all three digests (Helm chart, `tunnel-gateway`, `tunnel-client`) from the MCP tunnel releases page. Each digest starts with `sha256:`. Put those values in place of the placeholders in the verification command and in the later deployment commands. The same page is where you'll find the new value for cosign's `--certificate-identity-regexp` flag if the signing identity ever changes.